Clients that display the people and keys behind Claude Enterprise spend limit increase requests must tolerate missing details. A deleted account leaves both `name` and `email_address` as `null`, and `name` is also `null` for someone who never set one. The accompanying `user_id` is what `actor_ids[]` accepts. An `apikey_` value in `scoped_api_key_id` should be treated as a historical reference, because the key may have been deleted or revoked. In the Claude Enterprise Admin API (public beta, Enterprise plans with usage credits enabled), the user fields belong to `user_actor` and the key ID to `scoped_api_key_actor`.